Kai's harness is a layer of deterministic algorithms at the core of the cybersecurity company's architecture. It ingests, cleanses, deduplicates, validates, and chunks raw security data before any of it reaches the model. Claude then analyzes inconsistent findings and extracts insights from unstructured data. Kai routes that work across Claude Sonnet and Opus models, applying the one best suited to each task.